`/v1/sessions` is one of three applicable endpoints for the data handling rules of Claude Managed Agents (beta); `/v1/agents` and `/v1/environments` are the other two. The rules attached to these paths have two parts. Managed Agents is not eligible for HIPAA. It is also not eligible for zero data retention (ZDR), with self-hosted Managed Agents under Legacy ZDR as the exception to that second rule.